# How to let Claude's tools reach IPv6-only hosts in Claude Desktop on 3P

The boolean key `workspaceVmIpv6Enabled` appears in the app as "Enable IPv6 in the workspace VM". It assigns the workspace VM an IPv6 address so that Claude's tools can connect to IPv6-only hosts through the device. The setting has existed since version 1.52386.0.

1. **Check the platform.** The setting applies to macOS and Windows only.
2. **Test IPv6 on the device.** The VM has working IPv6 only where the device's own IPv6 works.
3. **Choose the key name by app version.** On Claude Desktop releases before 19.28495.0 the key is called `coworkVmIpv6Enabled`. Later versions read both names.

   ```json
   { "workspaceVmIpv6Enabled": true }
   ```

   For a release older than 19.28495.0:

   ```json
   { "coworkVmIpv6Enabled": true }
   ```

4. **Allow the destination by name.** Turning on IPv6 does not change which hosts are permitted, because this key is not a network access control. `allowedEgressHosts` keeps deciding which hosts tools can reach, by name, over either protocol. Use the host's name there, since `allowedEgressHosts` does not accept IPv6 addresses.
5. **Review network filtering.** Make sure your network filters the allowed hosts over IPv6 as you intend.